Non-empty `thinking` blocks and `text` blocks are the two kinds of content that an interface should render once thinking `display` is set on Claude Sonnet 5.6. The `display` field in the Messages API thinking configuration is what puts text into `thinking` blocks, which otherwise carry only a signature. Both block types should be shown in the order that they arrive in the response. As an additional measure, the prompt itself can ask the model for progress updates, the notes it writes between tool calls.